A developer at a freight company inherited an old application with hundreds of files and no map of how they fit together. He needs to change one convention everywhere, and he doubts that an AI tool is worth it if he must first spend days explaining the project to it.

Anthropic's Code Modernization Playbook calls the quality he is looking for deep codebase awareness. According to the playbook, effective agentic coding tools understand and navigate complex codebases without extensive manual setup. They should run multi-file tasks while automatically understanding project structures, dependencies and architectural patterns, and this understanding is what enables consistent changes across an entire codebase. When he tries a tool, he can check how much setup it demands and whether its edits stay consistent from file to file.